**What the scored variant can see after a merge**

Only the merged agent is available in the version of the system that the eval scores. The router therefore lists a single entry where there were two and loses its rules about which of the pair to call first. The original subagents are not deleted yet: their prompts and code remain in the repository, hidden from the router, until the person decides to keep the change. This arrangement comes from step 2, "Merge two subagents", in Anthropic's single-agent-loop-kit.